**If we run Claude Managed Agents ourselves, are model calls locked to the Claude API, or can they go through our company's gateway?**

You can choose. A self-hosted Claude Managed Agents server can send model calls to the Claude API, to a cloud provider, or to your own model gateway. This choice of inference provider is optional and exists only on self-hosted servers, not on the hosted service.

Expect the choice to affect other features. Web tools and fast mode depend on the inference provider. With a model gateway specifically, images and documents sent with a `url` source reach the model as only the URL, and sessions should be created without async tools.